**Q: My dependencies are sorted, but what goes in the plugins block for the Kotlin MCP client, and how can I tell the setup is right?**

For the Kotlin client in the Model Context Protocol (MCP) "Build an MCP client" tutorial, `build.gradle.kts` applies three plugins: Kotlin JVM at version 2.3.20, the `com.gradleup.shadow` plugin at version 8.3.9, and `application`. The `application` block then names `MainKt` as the main class.

```kotlin
plugins {
    kotlin("jvm") version "2.3.20"
    id("com.gradleup.shadow") version "8.3.9"
    application
}

application {
    mainClass.set("MainKt")
}
```

These blocks belong in the same file as your repositories and dependencies, and the tutorial's configuration replaces whatever the file held after project creation. To verify that everything is set up correctly, run the Gradle wrapper from the project directory:

```bash
./gradlew build
```